After swapping one Maven dependency for another to get MCP support, the developer of a construction-site safety checklist app finds that the class creating the Claude client can no longer be counted on. The edit replaced a dependency that should have stayed.

The client-side MCP helpers for the Anthropic Java SDK ship as an add-on, `com.anthropic:anthropic-java-mcp`. It belongs next to `com.anthropic:anthropic-java`, which is the artifact that provides `AnthropicOkHttpClient`. Declare both at one version:

```xml
<dependency>
    <groupId>com.anthropic</groupId>
    <artifactId>anthropic-java</artifactId>
    <version>3.27.0</version>
</dependency>
<dependency>
    <groupId>com.anthropic</groupId>
    <artifactId>anthropic-java-mcp</artifactId>
    <version>3.27.0</version>
</dependency>
```

Gradle users write two `implementation` lines with the same coordinates. The core library needs Java 8 or later, but the Java version that `anthropic-java-mcp` requires should be checked separately before deploying the checklist app.